Between 5 and 10 key files is what every exploration agent is asked to name, and Claude is then instructed to read all of those files itself so that it builds a deep understanding of the code. A comprehensive summary of findings and patterns follows the reading. The agents involved are the code-explorer agents of Phase 2, Codebase Exploration, in the `/feature-dev` command, which the Feature Development Plugin provides in the GitHub repository anthropics/claude-plugins-official.